**BM25 as the fix for precise term matching**

BM25 is a technique for lexical search, meaning classic text search that matches exact terms. Anthropic's Claude with Google Cloud's Vertex AI course recommends it for retrieval-augmented generation (RAG) pipelines that need precise term matching, such as finding an exact ID. BM25 doesn't replace the meaning-based semantic search already in the pipeline. The two are combined.